Why does a Python call such as `client.beta.webhooks.unwrap(raw.decode(), headers=headers)` verify a Claude Managed Agents webhook when no key appears among its arguments? The call receives only the decoded request body and the request headers. In a self-hosted worker, the client created with `anthropic.AsyncAnthropic(auth_token=environment_key)` obtains the signing key from the process environment. The value given as `auth_token` is the self-hosted environment's key, which is a different credential. The variable to set for webhook verification is `ANTHROPIC_WEBHOOK_SIGNING_KEY`.